**Scripted voice or same voice**

Dubbing a custom voice over Seedance video is an example of the one situation in which the QuickDesign skill lets Claude use text-to-speech, voice cloning and lipsync: the user explicitly wants a scripted voice. Requests about keeping a character's voice consistent are handled differently. If the user asks for "voice continuity", for the "same voice", or says "use this audio as reference", the skill points Claude to Seedance 2.0 R2V's voice reference through the QuickDesign CLI flag `--reference-audio`.